Some Claude API costs remain yours even after a customer links their Claude organization to your app so that they can pay for their usage. When you budget for Linked billing, which is in beta, expect your own organization to cover two kinds of work: anything submitted inside a message batch, and anything that uses billable code execution features. Marking either kind for the customer gets the request refused. Paying for these yourself isn't open to an organization that Anthropic limits to billing customers, since all of its model requests must bill a customer.